No token arrived from the admin, because only the address was wrong, so a developer at a comic-book subscription service wonders what to paste when rerunning the installer for its Claude Enterprise MCP tunnel on Docker Compose.

Nothing. Where the setup component issues the server certificate and you have no setup token for the correct tunnel, run only:

```bash
docker compose run --rm -T setup
```

If an Owner did give you one, use this form from the deployment directory. It prompts for the token and passes it as `API_TOKEN`:

```bash
(
  printf 'Setup token: '; read -rs API_TOKEN; echo
  export API_TOKEN
  docker compose run --rm -T -e API_TOKEN setup </dev/null
)
```

Its log ends with `init completed successfully`. Run either form immediately after removing the stored domain. Research preview tunnels require release 3.0.0 or later.